Sequential processing without error handling marks the "before" state of a logistics company's partner integration. After the partners' CSV files have been fetched from an FTP server with `mget PARTNER_SHIPMENT_*.csv`, each one passes through a Perl script and is then moved to `./processed/`:

```bash
for file in PARTNER_SHIPMENT_*.csv; do
  ./process_shipment.pl $file  # No error handling
  mv $file ./processed/
done
```

This loop belongs to the Bash script that Anthropic's Code Modernization Playbook uses as legacy sample code in its integration modernization scenario, where Claude Code converts the system to a REST API.